**`disableFeatureDiscovery` and `toolSearchEnabled` in Claude Desktop**

`disableFeatureDiscovery` hides feature announcements, and `toolSearchEnabled` enables tool search. Both are boolean MDM keys, meant for plist or registry deployment, that Claude Desktop added in v1.21459.0 on 2026-07-14. Their JSON equivalents, for a local file or bootstrap remote configuration, live in different objects: the first becomes `disabled` under `featureDiscovery`, while the second keeps its name under `workspace`.

```json
{
  "featureDiscovery": {
    "disabled": true
  },
  "workspace": {
    "toolSearchEnabled": true
  }
}
```